The dcf-model skill in Anthropic's financial-services repository tells Claude to attach a cell comment to each hardcoded value in a discounted cash flow (DCF) model at the moment that value is created. It lists the habits to avoid: entering all inputs without comments, planning to add them later, writing "TODO: add source", and leaving blue inputs (hardcoded values, shown in blue text) undocumented. The skill's reasons are that uncommented data can't be traced to its origin, fails xlsx skill requirements, is not audit-ready and wastes time when fixed later.